A Claude Code self-hosted runner can tell Anthropic that it exited because of a host drain and not an ordinary shutdown signal. For that, the host writes a marker file ahead of `SIGTERM`, so that the file is present when the drain begins. Keep the marker on a local filesystem where sessions have no write access. Draining behaves identically either way, `--drain-wait-sec` hold included. On Claude Code v2.1.271 or later, give the marker's location, unset by default, with `SELF_HOSTED_RUNNER_DRAIN_MARKER_FILE` or `--drain-marker-file`. Team and Enterprise plans get self-hosted environments as a public beta.

```bash
claude self-hosted-runner --environment-secret-file <path> --drain-marker-file <path>
```